**The `/mnt` symbolic link on a Mac running a Managed Agents worker**

The `/mnt` symbolic link is how a macOS host provides `/mnt/memory` to a self-hosted Claude Managed Agents worker, the process that downloads memory stores into the sandbox (beta, Claude API). It points to `/System/Volumes/Data/mnt` on the data volume, which is writable. macOS creates the link from a line in `/etc/synthetic.conf`, and you create `/System/Volumes/Data/mnt/memory` as the directory behind it. A plain `mkdir` can't stand in for the link, because the root volume on macOS is read-only. Administrator rights are needed for these steps.